**Q: New to plugins. I applied a theme from Theme examples and got a note that this window may not draw themes yet. Did the command fail?**

The command went through. Anthropic's Theme examples plugin needs a version of Claude Desktop that draws a mod's backdrop, meaning the scene a plugin paints, behind the chat. When no window has said that it draws one, every command still answers, but three actions add the note you saw: applying a theme, previewing a theme and typing `/fireworks`. A theme applied to the project is saved all the same, so your choice is kept even though the window has not reported that it can draw it.